Besides checking the signature, `client.beta.webhooks.unwrap()` applies an age limit to Claude Managed Agents webhooks. This beta SDK method rejects any payload that is more than about 5 minutes old, so a valid signature alone is not enough for acceptance. A Python Flask handler treats the rejection like any other verification failure:

```python
try:
    event = client.beta.webhooks.unwrap(
        request.get_data(as_text=True),
        headers=dict(request.headers),
    )
except Exception:
    return "invalid signature", 400
```